Handlers are the Anthropic C# SDK's form of middleware, code that intercepts requests and responses. You register them when creating the client with `Handlers = [first, second]`. For a single request, the C# SDK doesn't append a handler to that client list. You set a whole new list of handlers for the request, and they run in the order of that list. All other Anthropic SDKs place per-request middleware after the client's middleware.